**Two `tools` arrays around `createSdkMcpServer()`**

Adding an approval policy to an in-process MCP server in the TypeScript Claude Agent SDK (v0.3.301 or later) involves two arrays with the same name. The one passed into `createSdkMcpServer()` holds tool definitions and is the wrong place for policies. The right place is a second array, added after spreading the returned config object inside `mcpServers`, and each entry there pairs a tool name with `permission_policy`. In this code, `getTemperature` is a tool defined with `tool()`.

```typescript
const weatherServer = createSdkMcpServer({
  name: "weather",
  version: "1.0.0",
  tools: [getTemperature] // definitions
});

const mcpServers = {
  weather: {
    ...weatherServer,
    tools: [{ name: "get_temperature", permission_policy: "always_ask" as const }] // policies
  }
};
```